**Q: I wrote my Python function and it runs fine. I thought Claude on Vertex AI would pick it up from there. Am I done?**

Not yet. Writing the tool function, the Python function that Claude can call when it needs extra information, is only the first step. Two more remain:

1. Create a JSON schema that describes the function to Claude.
2. Integrate the function into your chat system.

Take a date/time tool such as `get_current_datetime(date_format="%Y-%m-%d %H:%M:%S")`. It may work when you call it yourself, but it still needs its schema and its connection to the chat system. Plan for most of the difficulty to come in those steps. The function itself is straightforward Python, and the complexity lies in properly connecting it to Claude's tool-calling system.